**How does Claude get a customer's order details when it answers a StubHub support question?**

It gets them through a RAG pipeline. RAG stands for Retrieval-Augmented Generation, and Anthropic's StubHub case study says this pipeline is what connects Claude to StubHub's internal systems. Three kinds of information come through it: real-time knowledge base data, customer details and order context. With that material available, StubHub's AI virtual assistant can work on requests such as tracking an order, helping with ticket access or resolving a policy question.